**Q: Does Vibecode plan to pick up new Claude models as they ship, and is Claude staying central to the product?**

Yes on both counts, going by the plans described in Anthropic's case study. Vibecode, whose platform lets people build mobile apps from a phone through conversation with Claude, plans to integrate new models immediately as Anthropic releases them. The company also expects Claude to remain at the core of its product, and it anticipates using Claude to create customized subagents and skills. These statements are Vibecode's forward-looking plans and expectations, as opposed to results that the company had already achieved.